Argo CD, or any similar tool that manages a self-hosted Claude Managed Agents deployment on Kubernetes, can work against a database restore. With automated sync enabled, it can undo the changes you make and restart the components you stop. Disable automated sync before you swap the databases. Keep it disabled until two conditions hold: everything is running again, and the tool's source matches what you deployed.